**Testing a Claude plugin on each surface**

Per-surface testing of a Claude plugin means trying it in every app its users will work in: Claude Code, claude.ai and Cowork. A plugin is a folder that packages skills, MCP connectors, commands and agents, and the apps differ in which of those parts they load. Skills and commands load everywhere. A local MCP server, one the app starts as a command, loads in Claude Code and in Cowork sessions that run on the person's computer, while chat ignores it. A successful run in one app therefore says little about the others.